A regional orchestra and its youth academy share one IT volunteer and one AWS account, but each has its own Anthropic organization. The orchestra drafts program notes with the Claude API and the academy builds practice plans. To keep things small, the volunteer sketches a single bucket with two folder prefixes and one encryption key.

With Enterprise Frontier Safeguards (EFS), in beta, only part of that sketch works. Several Anthropic organizations may share an AWS account for customer-owned storage, so no second account is needed. The bucket and key can't be shared, though. Each organization needs a bucket of its own, with its own KMS key. Using a bucket also ties it to one organization, so whichever group connects first claims it. The volunteer should create two Amazon S3 buckets and two keys in the shared account.